**When the card's country and billing address matter for Claude**

A card that originates in one country but carries a billing address in a different country may be declined when used to pay Anthropic for Claude, because the billing address needs to match the origin country. Agreement between the two is only part of the requirement. The address and the country must also be eligible for processing, which a customer confirms by consulting the list of supported billing locations that Anthropic publishes.